`ended_at` and `duration_minutes` are two fields of the downtime record in Anthropic's claude-for-manufacturing plugin, and null in both means the machine is still down:

```yaml
ended_at: null
duration_minutes: null
```

The plugin's downtime record contract classes this case as a degrade for the `daily-production-report` skill. The report lists the stoppage under exceptions as ongoing, leaves it out of the ranking of stoppages by minutes, and says that it was excluded.